A platform engineer looks after a large monorepo full of tests, fixtures, generated code and a huge `node_modules` folder. He fears a security report buried in noise, yet he suspects someone once committed a real key into a fixture.

The Claude Security plugin for Claude Code scans a large repository with attention on the code an attacker can reach. Tests, fixtures and generated code count as background rather than targets. A dedicated secrets pass still checks fixtures for real committed keys.

Unless he points it there, a codebase scan is told to ignore vendored and installed third-party code, such as `node_modules` or a virtual environment. It is told to read that code only to understand his own and to report no finding there. A scan of changes, which reviews a diff, still reviews a change to such code.